**One thinking block per turn, however many tools get called**

*My research bot runs several searches in a row with extended thinking enabled on the Claude API. I see thinking before the first search and none afterward. Is there a switch for this?*

There is, and it's a beta. Extended thinking (the fixed `budget_tokens` budget) has Claude think a single time, when the turn begins. Send the `interleaved-thinking-2025-05-14` beta and Claude can also think after tool results arrive, which is called interleaving.

The beta works only on certain models, so check interleaving support for yours in the extended thinking reference. Claude Opus 4.6 is a known exception: it ignores `interleaved-thinking-2025-05-14`. If your bot runs on Claude Opus 4.6, use adaptive thinking to get thinking after tool results.